`CLOUD_ML_REGION` is the environment variable that tells Claude Code which endpoint location to use on Google Cloud's Agent Platform (formerly Vertex AI). It accepts three forms of value: `global` for the global endpoint, a multi-region location such as `eu` or `us`, or a specific region such as `us-east5`.

```bash
export CLOUD_ML_REGION=us-east5
```

Claude model availability varies by location, so the chosen value may need to change to one that supports the wanted model.